**A 63% saving from changing only the prompt**

Dropping from 4,096 output tokens to 61 cut the cost of one Claude API call from $0.1585 to $0.0580, a 63% saving. Neither the token ceiling (`max_tokens=4096`) nor the system prompt differed between the two calls. The expensive request was open-ended and asked for a detailed adjudication memo on an insurance claim, while the cheap one spelled out a single-line output shape. These figures came from the output token demo in the Claude Cookbook guide "Cost Optimization on the Claude API" (August 2026).